**Timeline: setbacks and output in Michael Carpenter's Feature Factory project**

Michael Carpenter, Director of Product on Twilio's Programmable Voice team, built the Feature Factory development system with Claude Code. The milestones below come from his account in Anthropic's customer Q&A.

**Within the first four sessions.** His simple learnings file of API quirks and debugging insights failed. His next step was a "documentation flywheel," in which hooks write suggestions to a file Claude can read and the suggestions auto-clear once the docs are actually updated. His theory was that knowledge capture must be lower-friction than the discipline it replaces.

**The day the MCP server was configured.** This server wrapped every Twilio API that Carpenter could get his hands on, and it was broken from the start. Claude Code would spawn the process, get EOF (end of file) and quietly move on with no error or warning.

**The 35 days of silent failure.** Across 35 sessions without the tools, Carpenter and Claude Code built 8 validated use cases, documented 31 architectural decisions, created 7 specialized subagents and published an npm package.

**The fix.** It came to 53 lines of TypeScript. Once the tools worked, Carpenter said, deep validation caught bugs that manual testing never would have found. He nonetheless concluded that Claude Code is less a tool executor than a "cognitive amplifier."

**The 90-day total.** Carpenter, who worked as a product manager rather than a software engineer, counted more than 1,000 commits, 425 MCP tools, a published npm package and a Claude Code plugin. He said it worked because he knew Twilio's platform deeply and Claude Code could hold the whole codebase in context and reason across it, not because Claude Code wrote the code for him.